"Are we limited to a handful of approved integrations?" asks an engineering manager at a game studio. Her team uses some less common services, and she doesn't want to adopt a coding assistant that connects only to a few well-known ones.

According to Anthropic's announcement of June 18, 2025, Claude Code can be integrated with any remote MCP server. An MCP server exposes a service's tools and resources to Claude Code, and a remote one is added by its vendor's URL. Anthropic named the Sentry and Linear servers as examples, not as the whole set. It also said that the ecosystem of servers is growing, which means new capabilities are constantly coming online. So the manager's question for each service is whether a remote MCP server exists for it.